The sprinklers came on in a commercial greenhouse although the Python controller had answered Claude's watering request with a refusal. The grower's developer had supplied that answer from the loop:

```python
runner.append_messages(message, tool_results)
```

In the tool runner (beta) of the Claude API Python SDK, this call doesn't prevent the tool function from executing. Leaving the loop with `break` does stop the function, with one catch: the tool call stays pending. For that reason `runner.close()` has to come first.

```python
# inside the loop over the runner's messages, on a refused call
runner.close()
break
```

That ends the run. If the conversation should continue after a refusal, the check belongs inside the watering function, which returns a "user declined" result in place of opening the valves. A manual agentic loop is the recommended choice when a person approves each action.